# Design review: account handling for a connector that offers signing in with Claude

A team's website already lets people sign in with Claude, and the team now wants the same beta option on its remote MCP connector. Its draft plan received these review comments.

**Draft: "Create a second OAuth app just for the connector."**
Change this. Every OAuth app gives a person a different identifier, the `sub` claim in the ID token from `auth.claude.com`. Someone who signs up on the website and later adds the connector could end up with two accounts. One app should serve the product and the connector.

**Draft: "The app lives in our Claude Console organization, and our server authenticates with a client secret."**
Approved. The app belongs in that organization, and the server may authenticate as the app with either a client secret or a signed JWT.

**Draft: "Find returning users by email address."**
Use `sub` to find the account, since it stays the same on each sign-in through the app. The email address has a different job: it arrives when the app requests the `email` scope, and it is used with the `email_verified` claim to match an account that already exists.

**Draft: "The name field is mandatory at account creation."**
Make it optional. The token includes a name when the app requests the `profile` scope and the Claude account has one, so some tokens will lack it.

**Draft: "Create the account, then email the terms."**
Reverse the order. Under Section 2 of the Linked Identity Terms, the person must be shown both the privacy policy and the terms before an account is created. Add a task to read the same section's rules on when Sign-In Data, such as name and email address, has to be deleted.